Tracing a Claude API preserved-thinking failure back to code takes three pieces of information: a label, the edit itself, and a suspect location. The label is a `pattern` word with a `kind`, given in the API's diagnosis header. The edit appears as an attribution line such as `tools: X added`. Suspect locations are heuristic leads, for instance a tool listing fetched per request. One script shares the header's vocabulary, prints the attribution line, and reports the leads when run with `--scan`: `prefix_diff.py`.